**`.mcp.json` in a Claude plugin**

`.mcp.json` sits at the root of a Claude plugin folder and references the plugin's remote MCP server by URL. This one points at a server named `expenses`:

```json
{
  "mcpServers": {
    "expenses": {
      "type": "http",
      "url": "https://mcp.example.com/mcp"
    }
  }
}
```

Never put API keys or other secrets in this file. Every person who installs the plugin receives its files, including this one.